**Adding organization-specific vulnerability categories to an automated security review**

An organization may want its pull request security audit to look for vulnerability categories of its own, beyond common ones such as SQL injection, XSS and authentication issues. The Claude Code Security Reviewer GitHub Action (anthropics/claude-code-security-review) supports this with custom security scan instructions. They extend the set of security categories that Claude checks for, and the workflow input that carries them is named `custom-security-scan-instructions`.

```yaml
with:
  custom-security-scan-instructions: .github/custom-security-categories.txt
```